**I generated `data/ca.crt` and `data/ca.key` for my manual MCP tunnel install and signed the server certificate. Which file goes to Anthropic, and can I delete the CA key now that it's done its job?**

Register the CA certificate, `data/ca.crt`, in the Claude Console. Don't delete `data/ca.key`. In a manual deployment of Anthropic's Helm chart for MCP tunnels (research preview on Claude Platform, `setup.enabled: false`), no certificate-renewal CronJob exists, and you sign the replacement server certificate yourself. That signing needs the CA private key, so it has more work ahead at renewal time. Store it somewhere both durable and secure so that you still have it when the current server certificate is due for replacement.